**Troubleshooting: checking the MCP example project in two stages**

*Situation:* You are building the Python Model Context Protocol (MCP) project from the Claude Academy course on Claude with Google Cloud's Vertex AI, and you want to know whether the client, the server and the main application are cooperating.

**Why are there two sides to check?** The course has you write both an MCP server, which defines tools, and an MCP client, which connects the application to them. It does this only so that you can watch them interact. In a typical MCP project you would implement one or the other.

**Stage 1: test the client directly.** Have the testing harness in `mcp_client.py` call the client's `list_tools()` method and print the result, then run:

```
uv run mcp_client.py
```

A working setup should print the server's available tools, along with their descriptions and input schemas. Tools such as `read_doc_contents` and `edit_document`, both defined in the example server, should be among them.

**Stage 2: test end to end.** With client and server both working, run the main application and ask Claude, "What is the contents of the report.pdf document?" Compare what happens with the expected sequence:

| Step | Who acts | What should happen |
|---|---|---|
| 1 | Application | Sends the list of available tools to Claude |
| 2 | Claude | Decides to use `read_doc_contents` |
| 3 | MCP client | Calls the tool on the server |
| 4 | MCP server | Returns the document contents |
| 5 | Claude | Responds with the information |

If the run stops short, the first row that did not happen shows where to begin looking.